**Q: Before I touch any code, what's the mental model for the new message types in the Claude Java SDK v3? And will the API receive different JSON?**

Think of one class per role. In v2, `MessageParam` was a single class holding a `role` and a `content`. In v3, which sends API version `2026-10-21`, it is a union, meaning a value that is one of `UserMessageParam`, `AssistantMessageParam`, or `SystemMessageParam`. The nested `MessageParam.Content` class moved out and is now the top-level `MessageContentParam`.

The beta side mirrors this: `BetaMessageParam` is a union of `BetaUserMessageParam`, `BetaAssistantMessageParam`, and `BetaSystemMessageParam`.

This split leaves the message JSON as it was, with one exception. A beta system message is now written with `role` ahead of `content`.